When should a backup of a retired install's credentials go? For a Claude Enterprise MCP tunnel, the answer is once no install uses that certificate authority (CA). The live copies are removed from the departing cluster or host and nowhere else, using that install's own name, directory and cluster context, so that a later install can't pick up the same CA. This is the credential deletion step of removing an install.